**Where does the code run, and what's left afterward?**

*Beginner here. I upload a CSV, Claude writes a script and some intermediate files. Is all of that on my machine, or wiped when the response ends?*

With Claude's code execution tool, the work happens in server-side sandbox containers, which are isolated environments on Anthropic's side rather than on your computer. The data in a container is retained for up to 30 days, so don't assume it disappears when the response finishes.

That period applies to all data processed within the container environment. It includes execution artifacts, uploaded files and outputs, which in your case means the CSV, the script and the intermediate files. One exception: files that code execution creates in the Files API persist until you delete them.